**Q: If my agents communicate over a message bus, I'll have to update the existing agents' connections every time I add a new one, right?**

A: No. Avoiding that rewiring is one of the pattern's features. As Anthropic describes it in "Multi-agent coordination patterns" (April 10, 2026), agents on a message bus interact through two primitives: publish and subscribe. Each agent subscribes to the topics it cares about, and a router delivers the messages that match. A new agent with new capabilities can therefore start receiving relevant work without anyone rewiring the connections that already exist.